Getting a Claude Managed Agents (beta) agent to delegate tasks, write workflows and use agents defined by itself or by a workflow takes no individual switches, because the defaults already cover it. Both `subagents` and `workflows` start enabled, and `inline_agents`, the setting for such self-defined agents, starts enabled under each. On platforms other than Amazon Bedrock, the agent definition needs only the `multiagent_20261001` type:

```json
{
  "multiagent": { "type": "multiagent_20261001" }
}
```